# Worked example: reading a bucket after connecting Google Cloud in Claude Tag

Priya, an organization Owner, has just connected a Google Cloud identity in Claude Tag so that Claude can read the bucket `example-reports`. She left the service account field empty, and the access bundle she chose already applies to her team's Slack channel.

**Finding the connection.** She opens the **Cloud roles** table, which lists **Role**, **Access bundle**, **Allowed hosts**, **Added**, and **Actions**. Her provider's resource name ends in `providers/agents`, so the connection is called `agents`. Without a service account, the name is the provider's ID, the final part of the resource name. Had she entered a service account, the connection would be named after it, and the provider and **Google Cloud** chip shown beneath the name would be joined by the service account. **Remove** sits under **Actions**.

**Explaining the purpose.** Claude needs to know what the identity is for, so she adds this to the scope's custom instructions:

```text
Use the Cloud Storage JSON API at storage.googleapis.com to read the bucket example-reports. Google Cloud access is already set up.
```

She pastes no key or token. Agent Proxy performs the token exchange and attaches the Google credential to every request at the network boundary, outside the sandbox. She tells her team that some Cloud Storage requests don't work through the connection.

**Using it.** In a new thread, Claude has the connection with no extra step. A colleague is working in a thread that began earlier, so he asks Claude to use Google Cloud. Claude still can't, and he sends `@Claude !restart` in that thread. Claude carries on from a fresh session with the organization's current configuration.